Three questions help decide whether a job belongs in Claude Code's cloud automation. Can it proceed with nobody watching? Does it come up again and again in the same form? Is there a definite result, such as a groomed issue queue, a draft pull request, or a go or no-go message? Work that is unattended, repeatable, and aimed at a clear outcome is what cloud scheduled tasks, currently in research preview, are suited to.